**Q: First week as a Claude Tag admin. Is there a rule for when the API locks a domain entry, or is it arbitrary?**

There is a rule. In the Claude Tag API (beta, Claude Enterprise organizations only), a domain entry, meaning one allow or block rule in a Bundle, is read-only whenever it carries a setting that the API itself can't set. Three examples of such settings are a condition, which appears in `match.condition`; a priority of the entry's own, which changes where it falls in the order of precedence; and an approval requirement. One such setting is enough. These three are examples, so rely on the `read_only` boolean in the response. When it's `true`, updates and deletes return `400` with `domain_read_only`.